`num_success`, `num_blocking`, `num_non_blocking_error` and `num_cancelled` are the outcome counters on Claude Code's `claude_code.hook` span in OpenTelemetry traces (beta). In that order, they count hooks that completed successfully, returned a blocking decision, failed without blocking, and were cancelled before completion. The same span can carry `hook_definitions`, the hook configuration serialized as JSON, but only when `OTEL_LOG_TOOL_DETAILS` is set. The span itself exists only under detailed beta tracing (`ENABLE_BETA_TRACING_DETAILED=1` plus `BETA_TRACING_ENDPOINT`), a mode for debugging rather than production that requires organization allowlisting in interactive CLI sessions.